**Using an approval prompt as a stop button**

*In our Claude Managed Agents workflow, an engineer approves a database migration call, and we rely on the agent doing nothing until they decide. I assume that remains true with async tools enabled?*

That assumption breaks. With async tools, the mode that lets the agent continue while calls are open, an approval holds only its own call. The migration call would wait for the engineer, but the agent itself could carry on with other work and answer messages during that time.

If your rule is that all work must stop while a person decides, leave async tools off for those sessions. Omit the `async_tools` field when you create the session, or send `{"type": "disabled"}`. Since no session update changes the setting, the choice has to be made at creation.